**Advanced workflows in Claude Code slash commands**

Anthropic's claude-plugins-official repository on GitHub contains a plugin called plugin-dev, and that plugin includes a command-development skill about writing Claude Code slash commands. A slash command is a Markdown file with optional YAML frontmatter. One of the skill's reference files, advanced-workflows.md, deals with multi-step command sequences and composition patterns. It describes advanced workflows as ones that combine multiple commands, coordinate state across invocations, and build complex automation out of simple command building blocks.

The file presents three multi-step command patterns: the sequential workflow, the state-carrying workflow, and conditional workflow branching. It then turns to command composition patterns, among them command chaining and the pipeline pattern.

A *sequential workflow command* guides the user through a multi-step process. The reference names four key features of this pattern: numbered steps for clarity, Bash execution for context, decision points for user input, and suggestions for the next action.

A *state-carrying workflow* spans several invocations. One command writes state to a file, and later commands read that file. The benefits listed for it are persistent state across commands, clear workflow progression, safety checkpoints, and resume capability.

*Command chaining* divides the work differently. Each individual command stays simple and does one job, and a composition command, which the example calls a meta-command, orchestrates them. The example "Prepare for code review" command runs five commands in this order:

1. `/format-code`
2. `/lint-code`
3. `/test-all`
4. `/coverage-report`
5. `/review-summary`

After those steps are complete, it compiles the results and prepares review materials.